**Q: Odd result: I tested a faster setup for my Claude API app at 2 a.m. and it beat my lunchtime numbers easily. Ship it?**

Not on that evidence. Claude API latency varies with traffic load and time of day, so some or all of that gap could come from the hour and not from your change. A number recorded earlier isn't a valid baseline.

Rerun the test so the existing setup and the new one are timed side by side within one run. Give both the same tasks and send them from the same client. A lunchtime figure against a 2 a.m. figure fails that test, and so does timing one setup from your laptop and the other from a server.